**Which policies make the CLI stop and ask me?**

*I've run plenty of Claude Managed Agents sessions and want to predict when someone needs to be at the keyboard. Under what conditions does a tool call wait for a person?*

There are two. A tool call waits for approval when its policy is `always_ask`, and it also waits under the `auto` policy when the server reaches no determination. So `auto` does not guarantee a hands-off run.

If you're attached with `ant beta:sessions connect` (`ant` CLI 1.32.0 or later), the waiting call is easy to spot: the input line, where you would normally type a message, changes to the prompt **Allow tool call?** You answer with **Yes**, **No**, or **No, and tell the agent why**.